A developer who needs to send an end customer to the Verification Portal asks the Claude API for a link. That link is made for one user profile, so the request puts the profile's ID in the path and uses the POST method. The endpoint that produces it is named Create Action URL, and its route is `/v1/user_profiles/{user_profile_id}/action_urls`. The developer then gives the returned URL to the customer.